A preserved-thinking migration may be needed by a Claude API application whose code edits earlier conversation history. Under preserved thinking, the API checks some of the edits made to that history. Which edits are checked is listed in Anthropic's Preserved Thinking documentation, so that is the place to compare against what the code does. Editing history also has a latency cost of its own, because changing anything already sent can restart the prompt cache.